**Q: We're evaluating the Moda plugin for Claude for a whole department. Does it say anything about who uses it or how groups work together?**

Moda's listing in the Claude marketplace addresses both points. On adoption, it claims that Moda is "Trusted by thousands of teams, from small businesses to large enterprises." That statement is the listing's claim, and it gives no figure more exact than "thousands." On working as a group, the listing says you can organize your work with three features: team templates, sharing and permissions, and realtime collaboration. For a department, those are the items on the Moda listing that speak to shared use rather than to one person making designs with Claude.